**Outcomes and open scripts: the wait condition**

Outcomes in Claude Managed Agents are evaluated only after one of two conditions is met in a session with async tools. Either no script is open any more, or a stop ends the turn. A script here is something the agent starts that makes tool calls, and even a single open one is enough to keep the evaluation waiting.